**From what I remember, revealing a tunnel token in the Claude Tunnels API is a POST, same as rotating one. Have I got that right?**

Yes, both token endpoints use POST. Reveal Tunnel Token and Rotate Tunnel Token differ only in the last segment of the path:

```
POST /v1/tunnels/{tunnel_id}/reveal_token
POST /v1/tunnels/{tunnel_id}/rotate_token
```

In each path, `{tunnel_id}` stands for the ID of the tunnel you are working with. Send the `anthropic-beta: mcp-tunnels-2026-06-22` header with either call, since both require it. These two endpoints are part of the research-preview Tunnels API, which may change without a deprecation period.